In a pull request for a tax-free-shopping calculator, one reviewer writes "use extended thinking" and another writes "it's adaptive thinking now, same thing". The author wants Claude Opus 5.5 to reason more carefully over multi-country receipts and needs to know which reviewer to follow.

The two names describe separate modes. Extended thinking is the manual mode on earlier Claude models, where the developer supplies a `budget_tokens` figure. Adaptive thinking leaves the amount of thinking to the model, and the developer steers it with the effort parameter.

Claude Opus 5.5 uses adaptive thinking, always on. So the author's lever is effort, which defaults to `medium` on the Claude API for this model, and the `budget_tokens` suggestion belongs with code written for earlier models.